**Q: My Claude Approvals rule has `paths: ["*.md"]`, but it ignores the Markdown under `docs/`. Shouldn't that pattern catch every `.md` file in the repo?**

A: No. In a Claude Approvals rule, each pattern is a path from the directory that holds the `.claude` folder, so `*.md` matches only the Markdown files sitting beside the policy file's `.claude` folder. Write `**/*.md` to match any depth:

```yaml
  - purpose: "Markdown changes take one person."
    paths: ["**/*.md"]
    verdict: { claude: comments, seats: 1 }
```

The same starting point holds for a policy file in a subdirectory: in `services/billing/.claude/approvals.yml`, `api/**` matches files under `services/billing/api/`. Moves matter too. A moved file counts at both its old path and its new one, so a pattern that matches either location matches the change.